Admin API workspace creation for a customer-held bucket under Enterprise Frontier Safeguards (EFS) on Claude Platform requires a credential that can attach storage. The request sets these fields:

| Field | Value |
| --- | --- |
| `user_profile_id` | The customer's user profile ID |
| `safeguards_storage` | The registered bucket |
| `transcripts_storage` | The same registered bucket |
| `external_key_id` | The customer's key, only if one was registered |

Should the call return `baa_confirmation_required`, the workspace is created in the Claude Console instead.